**Per-million-token rates: `claude-mythos-5-2` and `claude-mythos-5`**

`claude-mythos-5-2`, the ID of Claude Mythos 5.2 for verified organizations, carries lower rates than Claude Mythos 5. Prices are in USD per million tokens.

| Token type | Claude Mythos 5.2 | Claude Mythos 5 |
|---|---|---|
| Input | $8 | $10 |
| Output | $40 | $50 |
| Prompt cache read | $0.20 | $1 |

These Claude Mythos 5.2 figures equal Claude Fable 5.2's. Cache read prices are model-specific, so $0.20 isn't a platform-wide rate.